**An `allowRead` that opens only new files under `build*`**

On Linux, an `allowRead` placed beneath a denied folder such as `build*`, `notes (draft?)` or `[user-id]` may reveal only files created later, while existing entries stay masked one by one. The cause is a deny that ends in `/**`. Because `*`, `?`, an unpartnered `[` or `]`, and brackets spelling no set all match themselves, the pattern reading finds the folder and the deny is applied as a pattern. Dropping the trailing `/**` from the deny is the advice given in the README of Anthropic Sandbox Runtime (srt).